The self-hosted worker in Claude Managed Agents (beta) places two security boundaries around any custom tool (a tool your code implements) that it serves. First, the worker runs inside your sandbox, so the tool reaches the internal services, credentials and network egress configured for that sandbox, and nothing more. Second, the environment key authorizes posting custom tool results, so the Claude API key stays off the worker host. On Claude Models on Google Cloud (Anthropic managed), the worker uses Google Cloud credentials instead of an environment key.